Prompts, tool inputs and tool results all travel to the inference provider when you run self-hosted Claude Managed Agents. The reason is that every model call the server makes includes the conversation up to that point. The inference provider is whichever service answers those calls: the Claude API unless you have configured a different one.